**Testing trust, hostnames and key in one sitting**

A self-issued certificate for a Claude Enterprise MCP tunnel has to answer three questions: does `ca.crt` vouch for it, which hostnames does it list, and does `tls.key` belong to it? With `ca.crt`, `tls.crt` and `tls.key` in the current directory, OpenSSL 3 answers them in that order:

```bash
openssl verify -CAfile ca.crt -no-CApath -no-CAstore -x509_strict -purpose sslserver \
  -auth_level 2 -verify_hostname docs.abc123.tunnel.anthropic.com tls.crt
openssl x509 -in tls.crt -noout -ext subjectAltName
[ "$(openssl x509 -in tls.crt -noout -pubkey)" = "$(openssl pkey -in tls.key -pubout)" ] && echo "key matches"
```

The hostname after `-verify_hostname` is an example; put the hostname of one of your own routes there.